Verification of an Enterprise Frontier Safeguards (EFS) workspace on Claude Platform involves two checks. First, open the workspace's side panel on the Claude Console's Workspaces page and confirm that **Case review by** shows **My organization** or **My organization (approved user profiles only)**. Second, confirm that the bucket change took effect, and do so ahead of real traffic. Sealed Safety Data might land in Anthropic-managed storage until the change is in force.